**I passed `limit=10` when listing Claude workspaces in Python, and my loop printed more than ten. Bug?**

It's expected. In the Anthropic Python SDK, iterating over the result of the Admin API's workspace list call fetches further pages automatically. The `limit` argument sets how many workspaces come in each page, not how many you get in total.

```python
import anthropic

client = anthropic.Anthropic()  # Admin API key in ANTHROPIC_API_KEY

workspaces = client.organization.workspaces.list(limit=10, include_archived=False)

for workspace in workspaces:
    print(f"{workspace.id}: {workspace.name}")
```

This loop requests pages of 10 and keeps going as more pages are needed. If you want only the first ten workspaces, count them and break out of the loop yourself.